**Newbie question: the analytics examples filter on things like `wrkspc_...` and `apikey_...`. Where do those values come from?**

They're the IDs of your own workspaces and API keys, and there are two ways to find them. Programmatically, call the List API Keys endpoint for key IDs and the List Workspaces endpoint for workspace IDs. By hand, look them up in the Claude Console.

Once you have them, pass them to the filters of the Usage and Cost Analytics API (beta): `workspace_ids` and `api_key_ids` in the Python SDK, or bracket notation such as `api_key_ids[]=apikey_01Rj2N8SVvo6BePZj99NhmiT` in a query string. Each filter takes up to 100 values. The API key dimension applies only to Claude Console organizations, so for other organizations that filter matches nothing.